A farm-advice chatbot serves seed cooperatives through Claude Models on Google Cloud (Google managed). Its developer searches the Google Cloud side for a place to register each cooperative as a distinct customer and finds nothing.

The records he wants are user profiles, which attribute requests to end customers, and for this platform they live elsewhere. He creates them in an organization on the Claude API, unless he chooses an organization on Claude Platform on AWS instead, where profiles don't always report restrictions or bans. That organization's credentials only manage the profiles, and requests to Claude keep using Google Cloud credentials. If the chatbot also serves cooperatives on the Claude API, every profile belongs in the organization that serves them there. The choice deserves care, because he can't unlink a project himself once it is linked.